**Counting the cost before pulling the plug**

A genealogy service's agent, running on self-hosted Claude Managed Agents, has spent hours assembling family trees when its sandbox starts acting suspiciously. The developer wants it stopped but would hate to lose the work.

Stopping a sandbox by hand can lose data in three ways:

- Memory edits that the worker hasn't uploaded are lost.
- If the session has ended, stopping its sandbox can delete the session's files.
- On Kubernetes, `/workspace` can go with a pod that shows `Terminating`.

So the developer decides before the stop whether to copy the session's files. Copying has its own price: the sandbox's code runs while the copy is in progress, and compromised code can use the sandbox's network access during that time. He weighs the family-tree files against that extra running time, makes the choice, and only then stops the sandbox.